A file watcher restarts an aquarium-supply store's stocking-advice bot whenever the identity token on disk is replaced. Shoppers lose their conversation each time, and the developer wants the restarts gone.

The Anthropic SDK can follow the file on its own. In Workload Identity Federation with Idira Secure Workload Access (SWA), spiffe-helper fetches a JWT-SVID (a short-lived JWT carrying a SPIFFE ID) from the SWA Agent, writes it to a file, and replaces it before it expires. One environment variable, set alongside the rule, organization, service account, and workspace ID variables, tells the SDK where that file is:

```bash
export ANTHROPIC_IDENTITY_TOKEN_FILE="/run/swa-agent/anthropic/token"
```

Each time the SDK needs a new access token for the Claude API, it rereads this file, so the watcher can be removed. Make the file readable only by the workload, since any process that can read it can call the Claude API as that workload.